**Decision guide: does the iubenda plugin for Claude fit your work?**

"iubenda: Privacy policy & cookie banner" is a Claude marketplace plugin that lets a person manage a website's privacy compliance by asking Claude. It is listed for GDPR and CCPA compliance and covers a cookie scanner, cookie consent, and terms and conditions. Four checks help compare it with your situation.

**Your role.** The listing says the plugin is built for founders, agencies and developers. More precisely, it is aimed at people in those roles who need to meet privacy requirements.

**The rules in question.** Compare the requirements you already know apply to you with the ones the listing names:

- the General Data Protection Regulation (GDPR)
- the EU ePrivacy Directive
- the California Consumer Privacy Act (CCPA) and other US state privacy laws
- privacy rules across markets

**Your iubenda plan.** The choice of plan does not rule the plugin out. It works with every iubenda plan, and the free plan is included.

**How you want to make changes.** The plugin takes the configuration of a cookie consent banner in plain language. The settings named for this are the banner's position, its colors and its consent behavior. The plugin also supports updating your documents whenever your site changes, which is relevant if you expect to revise them after the first version.